**Zoom Agentic Search for Claude: what are its answers based on?**

According to its Claude Marketplace listing, Zoom Agentic Search for Claude produces its responses using Zoom's unified context layer. The listing describes those responses in two ways. They are grounded, with a user's latest meeting summaries, work conversations, documents and connected data sources serving as context. They are also permission-aware, which means that retrieval respects the permissions the user already has. The listing's own wording is that the product "gives you grounded, permission-aware responses using Zoom’s unified context layer."